**Q: New to this. If my process crashes halfway through a custom tool call in Claude Managed Agents, what happens to that call when I'm using the SDK's runner?**

It runs again. With the session tool runner (the Python, TypeScript and Go SDK helper that executes custom tools in your application and sends back their results), a tool that was in progress when the process died is executed a second time.

Write your tools so that repeating them is safe. A read-only tool such as a weather lookup is already fine. A tool with side effects needs more thought: one that creates an order could have created it just before the crash, so it should check whether that work is already done before doing it again.